**Why Cognition routes long-horizon work to Claude**

Cognition, the maker of the AI software engineer Devin, routes work across multiple models. In a Q&A with Anthropic, CEO Scott Wu was asked what makes Claude suited to the autonomous, long-horizon portion of that work, meaning tasks that an agent carries out on its own over an extended run. He answered about Claude models as a group and gave three reasons.

The first was endurance on long-running tasks. Wu's observation was that a lot of models lose the thread after enough time, becoming confused or forgetting what they were doing. By contrast, he said, "Claude models have been ahead of the curve at being able to follow through and consistently work on a longer-running task."

Intelligent tool use came second. Devin gives the model access to the PR (pull request) itself, the commit history, files in the codebase, and the ability to ask a clarifying question. Wu argued that it takes a certain kind of intelligence to know how to use these tools, or when to use a tool at all.

He called the third reason more subjective. A user wants to hand over a two-line description and have the agent expand on it, already knowing what the user means about the other details. Wu said this differs a little from the binary question of whether the task was done, and that Cognition has often found Claude models perform particularly well at it.

Wu singled out one release. Claude Sonnet 3.6, which came out in 2024, produced the biggest leap Cognition had seen in its internal benchmark score. Once Cognition began using it internally, merged PRs per week rose 3.5x, which Wu attributed to the many additional tasks that became workable with that model.